Part 0 of the `cold-start-interview` skill, the setup interview of the privacy-legal plugin in Anthropic's claude-for-legal GitHub repository, carries the title "Who's using this, and what's connected." It is made up of three quick questions that Claude asks before getting into privacy specifics. According to the skill, these questions "shape how the plugin works, not what it can do."